**Four mistaken beliefs about customer-managed keys on Claude**

Customer-managed encryption keys (CMEK) let a customer keep the encryption key in its own key management service (KMS) while Claude holds a record pointing to it. Each belief below sounds plausible and is wrong.

**"Revoking Anthropic's access takes effect at once."** Removing access or disabling the key can need up to 1 hour to apply. Requests in flight in that window might still succeed. Anthropic loses the ability to decrypt the protected data within about an hour of the key being disabled.

**"A disabled key stops the retention clock."** Retention periods aren't paused by disabling. Turning the key back on restores access to the data it protects, but the days it spent disabled counted toward retention like any others.

**"Batch jobs need custom retry code for a KMS outage."** When requests fail because Anthropic couldn't reach the key, the Message Batches API retries them for you. It stops when the key is available or when the batch expires. On the Messages API the same failure comes back as a 503 error with the code `cmek_key_unreachable`, which the caller can retry.

**"A Claude Enterprise organization can drop CMEK later."** On Claude Enterprise the key is added to the organization, and that organization can neither change keys nor stop using CMEK. The workaround of creating a new workspace with a different key, or with none, belongs to Claude Platform.